On Monday morning, a furniture retailer's marketing assistant has four jobs: put a chair on a white background, sharpen an old 720p clip, repeat one edit across five product photos, and fix a typo in a website script. Which of these belong to the `quickdesign` skill for Claude?

The first three do. The skill, which drives the `quickdesign` CLI for AI media, is meant for talking-avatar or UGC (creator-style) videos, multi-segment promos or explainers, and image edits and generation. That last group covers angle change, state change, product on white background, lifestyle composite, brand-kit-styled creatives and multi-product reference composition. It also covers video upscale, bringing 720p / 1080p output to 1080p / 4K, and bulk or batch creative production.

The typo falls outside it. The skill is not for pure text generation, code edits or search, which have their own tools.